Vaults in Claude Managed Agents are stores of credentials for third-party services, kept per user. You register the credentials once. After that, you reference them by ID at the moment you create a session, which means a new session needs an ID and not a fresh registration of the same credentials.